**Self-quiz: predict what `drop_block_probe.py` does**

`drop_block_probe.py` is a Python script that tests preserved thinking, the check on models such as Claude Fable 5.2 and Claude Sonnet 5.5 that ties each `thinking` block to the unedited conversation before it. Its `--self-test` replays one block honestly and once with the first user message edited. Try each item before reading the answer.

**1. Both `ANTHROPIC_API_KEY` and `ANTHROPIC_AUTH_TOKEN` are exported. What reaches `/v1/messages`?**
Only the token, as a bearer token. The API key travels in `x-api-key` when it is the credential in use, but it is omitted when the token is also set.

**2. You forgot to pass `thinking-binding-controls-2026-08-01` on the command line. Is the run spoiled?**
No. The probe includes that beta value every time, and the bare command suffices on the Claude API. The `--beta <value>` flag exists for additional betas that your production requests carry.

**3. A colleague hands you request captures from Google Cloud Vertex AI. Can the probe replay them?**
It cannot, and the same holds for Amazon Bedrock, because the probe is first-party only. Send the requests with that account's own client and read `input_transformations` in the responses to see dropped blocks.

**4. The self-test prints `NOT WIRED` and exits 1. What happened, and what are the suspects?**
The replay with the edited message kept its thinking block, so the check is not running for that request. Look for a wrong model id, a platform that lacks the controls, an absent header, a typo in the field name, or a gateway or proxy that discards the `anthropic-beta` header or the `block_binding` field. Stop measuring until the cause is found.